Does a code review bot need its own recovery logic for a refused credit? Its maintainer is drafting a handler after reading that a Messages API request can be rejected with status 400 and a message including `cannot be redeemed from a sandbox with restricted network access; retry without it`.

That error appears when a request redeems a fallback credit from a `limited` cloud sandbox on Claude Managed Agents (beta, header `managed-agents-2026-04-01`). The bot, however, does its work by running Claude Code inside that sandbox. Claude Code retries without the credit on its own after this 400, and the Claude Agent SDK does the same, so the maintainer can drop the handler.

A separate script in the same sandbox that calls the Messages API directly is a different case. It should be moved out of the sandbox, or it can retry without the credit after the 400.